`age-keygen -o` and `age-keygen -y` together produce a backup key for self-hosted Claude Managed Agents when you don't have one yet. The first command writes the private key, and the second writes the public key to its own file:

```bash
age-keygen -o cma-backup.agekey
age-keygen -y cma-backup.agekey > cma-backup.agepub
```

Store `cma-backup.agekey` somewhere apart from your backups, because no restore is possible without it. `cma-backup.agepub` stays in your current directory, where the pre-upgrade database backup command reads it. Use `age` version 1.4.0 or later.